Add Project Tag Value, part of the beta organization reference for the Claude API, puts a value on the list that belongs to a project tag key. Its method and path are:

`POST /v1/organizations/apps/project_tag_keys/{project_tag_key_id}/values`

The tag key is the one whose ID fills `{project_tag_key_id}`. When the submitted value is already on that key's list, the endpoint returns the value unchanged.